**Q: A colleague reviews business rules without the code-modernization pane, and I use the pane's review deck. I believe our verdicts land in the same files and my deck won't wipe out hers. True?**

A: True. The code-modernization plugin has its own command for people without the live pane:

```
/code-modernization:modernize-review <system> [flagged|p0|all]
```

It asks the same questions in pop-ups, writes the same two files as the deck (`RULE_REVIEWS.json` and `RULE_REVIEWS.md`), and can keep a reviewer's own words as a `note`. The pane's review deck shows that note on the rule card and keeps it when recording a new verdict. The deck also reads the file again before it writes, so whatever the command recorded in the meantime is not lost.